None of the ready-made IAM policies for Claude Platform on AWS is tied to a particular workspace ARN, since all five apply to `Resource: "*"`. They differ in which actions they allow. Four grant defined subsets: `AnthropicSelfHostedEnvironmentAccess`, `AnthropicLimitedAccess`, `AnthropicInferenceAccess` and `AnthropicReadOnlyAccess`. The fifth allows `aws-external-anthropic:*`, meaning every action under the service prefix, and AWS names it `AnthropicFullAccess`.